Two brothers are splitting the cost of renovating their mother's kitchen. Rafael has worked through the cabinet options in a thread inside his personal Claude project, and he wants Luis to read the reasoning himself rather than get a secondhand summary over the phone.

Rafael can send a link. The Claude changelog says: "In beta, you can share a thread from a personal project by link, and signed-in viewers can read it." What gets shared is a thread, it comes from a personal project, and the link is the means of sharing. Rafael shares the cabinet thread by link and passes that link to his brother.

On the receiving side, the access described is reading, and it is for viewers who are signed in, so Luis needs to sign in to read the thread. Thread sharing by link is a beta feature.